`To turn thinking off on this model, send "thinking": {"type": "between_tools"}` opens the 400 that a developer sees after asking Claude Sonnet 5.5 for `thinking: {type: "disabled"}` through the Claude API. One way out is to leave thinking on and lower the effort. The other follows the message, provided that the request has no additional `thinking` field, makes no per-message effort change, and stays at effort `high` or less. At `xhigh` or `max`, or on any model besides Claude Sonnet 5.5, a 400 comes back for `between_tools`.